**An install that keeps landing on 0.x**

Suppose a service image is rebuilt and the installed Claude API client still reports a 0.x version:

```bash
python -c "import anthropic; print(anthropic.__version__)"
```

One thing to check is the interpreter. Under Python 3.9, `pip` goes on selecting the final 0.x release, so the service runs without errors and without the upgrade. The cause is the minimum Python version of the `anthropic` Python SDK 1.x, which is 3.10. Moving the environment to 3.10 or newer is what makes the 1.x line available.